When the chat client supports MCP Apps, the MakeBox for Pinterest plugin for Claude can show a panel next to the conversation. That panel is for creating Pinterest Pins with file upload and for reviewing the queue, boards, journal and analytics. Without MCP Apps support in the client, the panel is not available. The component that opens it is `pinterest-workspace`.